Brand colors, logo and fonts for an ad should match what the business owner has really used in the past; when nothing is on file, the instruction to Claude is to ask one time and record the answer, not to choose on the owner's behalf. This check accompanies a brief covering the message, format, visual, text on the art, secondary text, brand, things to avoid and deliverables. Anthropic's ad-manager skill, in the Small Business plugin, shows that layout in an example for an invented company.